**Q: Where do I add an authorization server for Claude Tag? And can any admin do it?**

A: Open the admin settings, find **Claude Tag** in the sidebar, and go to the **Federated agent access** page at `https://claude.ai/admin-settings/claude-tag/federated-cloud-access`. On that page, use the **Authorization servers** section, which is where you connect an OAuth 2.0 authorization server that your organization runs so that Claude can obtain access tokens for your APIs. Being an admin isn't enough on its own. Connecting a server requires either an organization Owner or an admin who has full Claude Tag management permission, so confirm that you hold one of those before you begin.